**Nearly all my agents need the same scope. Can I make its role a default role and save the clicking?**

*Twenty agents on self-hosted Claude Managed Agents, one MCP server, and a lot of repetitive work in Keycloak.*

Please don't. A realm role that backs an MCP server scope has three restrictions: it holds no other role, it stays out of the default roles, and it stays out of every group. That rules out the group shortcut as well, and the agents' users are created with no group anyway.

The way to grant it is direct assignment. Open each qualifying user's **Role mapping** tab and add only the roles for that agent's scopes. After any change to roles, repeat the role removal test.